**`CLAUDE_CLIENT_PRESENCE_FILE`**

`CLAUDE_CLIENT_PRESENCE_FILE` holds the path to a file that an external tool, such as a screen-lock listener, creates when you unlock your screen and deletes when you lock it. While that file exists, Claude Code skips Remote Control mobile push notifications for permission prompts and questions, except in server mode. It requires Claude Code v2.1.181 or later. In a settings file, write the absolute path, because `~` and `$HOME` are not expanded there:

```json
{
  "env": {
    "CLAUDE_CLIENT_PRESENCE_FILE": "/home/you/.screen-unlocked"
  }
}
```